# How to Find the Classic Zoom Scope for an API Call

1. **Open the reference.** In Anthropic's knowledge-work-plugins GitHub repository, go to `partner-built/zoom-plugin` and open `skills/oauth/references/classic-scopes.md`. The file organizes Zoom's classic OAuth scopes, the named permissions an app requests, by category. Every entry has a brief description and a list of associated APIs, and the file credits https://developers.zoom.us/docs/integrations/oauth-scopes/ for its content.

2. **Search for the API's name.** A search for "Download an invoice file" lands on `billing:master`, which lists that API and "Download an invoice file (v2)". The same entry includes getting and updating billing information, listing billing invoices, getting invoice details, listing upcoming renewal accounts, and generating, listing, downloading and deleting sub accounts' billing invoice reports.

3. **Check every match.** An API can appear under scopes in different categories. "Get plan usage" turns up under `account:master` in Account and again under `billing:master` in Billing, and "List upcoming renewal accounts" does the same.

4. **Watch for scopes with matching lists.** A search for "Create a new secondary calendar" finds both `calendar:write` and `calendar:write:admin`, which share 16 APIs. For events, they list inserting, quick adding, importing, updating, moving and deleting. For calendars, they list creating a secondary one, updating one and deleting one owned by a user. They also list inserting, updating and deleting calendars in the user's own calendarList, creating, updating and deleting ACL (access control list) rules, and patching the authenticated user's calendar settings.